**Prompt handling: invisible Unicode characters**

Prompt handling in Claude Code was improved in version 2.1.277, released September 18, 2026. Invisible Unicode formatting characters and tag characters found in a prompt were removed. The result was not sent straight away: Claude Code showed the cleaned prompt to the user for review before it was sent.